When a user asks for Claude Managed Agents (beta) client code that produces one deliverable but supplies no grading criteria, the session should still get an outcome, meaning a graded definition of "done". The code's author drafts 5-10 concrete criteria from the user's task description, addressing format, required content and a quality floor. That draft is commented as something for the user to tune, and it goes into `user.define_outcome` as a starter `rubric`.